**Q: Are sending files to connectors and getting files from connectors one switch in a Claude organization? I want to track changes to both.**

They are two settings, and Anthropic's Compliance API logs them under two update types. Both appear in the `updates` array of `ClaudeOrganizationSettingsUpdated` activities in the feed at `GET /v1/compliance/activities`. Watch `connector_file_uploads_enabled` for the setting that lets members send files to connectors, and `connector_file_downloads_enabled` for the one that lets members get files from connectors. Each entry has `previous_value` and `current_value`, optional booleans that may be null. An entry for the upload direction being turned off would be:

```json
{
  "type": "connector_file_uploads_enabled",
  "previous_value": true,
  "current_value": false
}
```